Feature lockdown, among the IAM policy patterns for Claude Platform on AWS, turns off two capabilities on one chosen workspace: batch processing and file upload. Synchronous inference through `POST /v1/messages` stays available. The pattern suits a workspace that handles Zero Data Retention (ZDR) data, which must not persist server-side. It works by denying `aws-external-anthropic:CreateBatchInference` and `aws-external-anthropic:CreateFile` on that workspace's ARN. Two limits apply: the lockdown stops creation only, and because it contains nothing but a Deny, an Allow policy such as `AnthropicInferenceAccess` must be attached next to it.